# Audience summaries in the Employment Counsel plugin

The Employment Counsel plugin, named `employment-legal` in Anthropic's claude-for-legal GitHub repository, supports in-house employment law workflows. One of its skills, `investigation-summary`, handles the point at which a privileged investigation memo has to be communicated to people who should not see the full privileged work product. The skill drafts a stripped-down summary from the memo, shaped for one particular audience.

Three audiences are supported: HR, leadership and outside counsel. Each receives a version of different depth. A summary for HR contains no privilege analysis. A summary for leadership stays high-level. A briefing for outside counsel includes full context. The same memo can therefore yield three different documents, depending on who is going to read the result.

The detailed rules for what gets stripped out for each audience are not written in `investigation-summary` itself. They live, together with the summary templates, in a separate reference skill called `internal-investigation`. The `investigation-summary` skill tells Claude to load that reference skill before doing substantive work and then to run its Mode 5, which is labelled Audience summary.

The plugin's README sets a condition that covers these summaries along with everything else the plugin produces: "Every output is a draft for attorney review — cited, flagged, and gated — not a legal conclusion." A lawyer reviews, verifies and decides.